# Seat tiers and group mappings in Claude for Government

A seat tier in Claude for Government has a number of seats, a set of allowed models, and a spend limit. A group mapping ties a directory group to a seat tier or role, and directory sync (SCIM) brings members and groups in from the agency's directory. Four releases in November 2026 shaped how these parts interact.

Release 2026.11.05.1 addressed new members. It made group mappings apply at first sign-in for members the directory has already synced with that email. It also added **New members start here** to Anthropic-managed seat tiers. While that option is on, new members in no mapped group start on that tier or get no seat. When the mapped tier or the **New members start here** tier is full, a member who signs in gets no seat, and SCIM doesn't add or re-enable the member.

Manual overrides were the subject of release 2026.11.02.1. A seat tier or role that an admin sets against a mapping usually returns to the mapped value sooner than before, except a primary owner role. If the mapped tier has no free seat, the member stays on the tier the admin set, and a member waiting for a seat can take the seat they left.

Two further changes guard the act of mapping. Release 2026.11.03.1 (breaking) made the Group mappings page refuse a tier that allows no models or has a $0 spend limit, because the group's members could not have used Claude for Government; existing mappings to such tiers stayed. Release 2026.11.04.1 made the confirmation warn that members already on an Anthropic-managed tier who are in no mapped group may be moved to a different tier when a group is first mapped to it.